`inference_hooks_signing_secret_generated` (the `InferenceHooksSigningSecretGenerated` object) is an activity type in the Claude Compliance API feed, `GET /v1/compliance/activities`. It records that a request signing secret was generated for the organization's Inference hooks configuration. Its `rotated` boolean is `true` when the generation replaced an existing signing secret and `false` when it created the organization's first one. Replacing a secret invalidates the previous one immediately.